The `max_uses` count for web search in the Claude Messages API carries over when a request continues a turn. Two kinds of request do that: one that resumes after `pause_turn`, and one whose last message contains only `tool_result` blocks. Searches from the turn's earlier requests still count, except those Claude ran from code execution through dynamic filtering. Resumable Messages, which are in beta, work differently. When a turn is resumed with a resumption token, `max_uses` applies to each request, and the turn's total can go past the configured number.